**Default delivery rules when no `crossSessionInbound` value applies**

Claude Code's default for inbound cross-session messages depends first on the receiving session. If the receiver prompts for permissions, each message is delivered, and one is held for your approval only when the sender identifies itself as bypassing permission prompts. If the receiver bypasses permission prompts, each message is held for your approval, except when the sender identifies itself as also bypassing, in which case it's delivered. Exceptions exist, such as messages refused in some Agent SDK apps.